# Rate Limits for Claude Code Teams on the Claude Console

An organization that runs Claude Code through the Claude Console, on the Claude API, plans its capacity with two rate limits. Tokens per minute (TPM) measures how many tokens pass through, and requests per minute (RPM) measures how many calls are made. Anthropic recommends per-user values for both, based on team size.

| Team size | TPM per user | RPM per user |
| - | - | - |
| 1-5 users | 200k-300k | 5-7 |
| 5-20 users | 100k-150k | 2.5-3.5 |
| 20-50 users | 50k-75k | 1.25-1.75 |
| 50-100 users | 25k-35k | 0.62-0.87 |
| 100-500 users | 15k-20k | 0.37-0.47 |
| 500+ users | 10k-15k | 0.25-0.35 |

The values fall steadily from the top row to the bottom. A team of three plans for 200k-300k TPM per person, while an organization of more than 500 plans for only 10k-15k. Concurrency explains the decline: in larger organizations, fewer users tend to be running Claude Code at the same moment.

A recommendation such as 0.37 RPM would make little sense as a personal ceiling, and it is not one. The rate limits apply to the organization as a whole, not to each individual. The per-user number is a planning share, and one developer can temporarily consume more than that share while colleagues are not actively using the service. An engineer at a 300-person company, where the planning figure is 15k-20k TPM, can go above 20k tokens in a minute when others are idle.